**How to make Claude Code check unit tests before it finishes**

An agent hook on the `Stop` event can confirm that a project's tests pass before Claude ends its turn. An agent hook is an experimental Claude Code hook type that hands a check to a subagent with tools; for production workflows, prefer command hooks.

**Step 1: Declare the hook.** Set `type` to `"agent"` and write the check as the prompt. The placeholder `$ARGUMENTS` marks where the hook input JSON goes.

```json
{
  "hooks": {
    "Stop": [
      {
        "hooks": [
          {
            "type": "agent",
            "prompt": "Verify that all unit tests pass. Run `npm test` and check the results. $ARGUMENTS",
            "timeout": 120
          }
        ]
      }
    ]
  }
}
```

The available fields mirror those of a prompt hook, with two differences. Agent hooks have a default timeout of their own, which the `"timeout": 120` (seconds) above replaces, and they have no `continueOnBlock` field.

**Step 2: Permit the test command.** Agent hooks run in `dontAsk` mode, in which Claude Code denies any command that needs approval. Add an allow rule such as `Bash(npm test *)` so the subagent can actually run the tests that the prompt asks for.

**Step 3: Know what happens at run time.** When `Stop` fires, Claude Code spawns a subagent with your prompt and the event's JSON input. The subagent can look through the project using tools like Read, Grep, and Glob, and it has up to 50 turns before it returns its `{ "ok": true/false }` verdict. If the verdict is `false`, the reason goes back to Claude and the turn continues.